A product manager at a software vendor has built a management tool for Model Context Protocol (MCP) servers. She hears that enterprise practitioners meet regularly in an MCP community group and plans to ask for a slot to demo her product.

That plan does not fit the MCP Enterprise Interest Group. All of its discussions and sessions are protocol-focused and vendor-neutral, and the group is not a venue for product pitches or vendor-specific marketing. Participants take part as practitioners who share deployment experience and requirements, not as representatives promoting commercial solutions.

Her way to contribute is to leave the demo out and describe what she has learned from production deployments: which requirements came up, and where the protocol did not yet cover them.